Lucas works on a small laptop and keeps his terminal in a narrow split beside his editor. Before installing a tool for reviewing Claude Code's edits, he wants to know what happens when there's no room for its panel.

Replay Theater, a Claude Code mod in claude-code-playground, normally opens a `Pane`, placed inline above the prompt or docked to the right in the fullscreen layout. If the terminal can't place a pane, the mod draws the replay in the band above the prompt instead, the area called `AbovePrompt`.

This fallback is untested. The mod's authors tried widths of 80 and 120 columns, and both placed the pane, so the fallback never came into play. Lucas can see what his own window does for one session, from the repository's `claude-code/mods` folder:

```bash
claude --plugin-dir ./replay-theater
```